Numbers such as 429 and 529 are one way for a Go program to tell Claude API failures apart, and names such as `"rate_limit_error"` and `"overloaded_error"` are another. The number lives in `StatusCode` on the `*anthropic.Error` that `errors.As` extracts. For the name, the Go SDK provides the method `.Type()`, its counterpart to the `.type` property of the Python, TypeScript, Ruby and PHP SDKs.

```go
// apierr is the unwrapped *anthropic.Error
log.Println(apierr.StatusCode, apierr.Type())
```